**Unreachable server or refused URL: which MCP Inspector failure a retry repeats**

Retry logic around the MCP Inspector CLI should separate network trouble from a URL that the CLI declines to contact. DNS failures, refused connections, timeouts and `fetch failed` exit with `4`, and so does a `--server-card` card that can't be fetched, named `server_card_unavailable` in the stderr envelope. A link-local or cloud-metadata address, a scheme other than http(s), or a redirect the CLI won't follow is blocked by the destination guard, and running the command again gives the same outcome. That refusal is exit code `12`, named `fetch_refused`.